**Classifying or summarizing text from a Claude Code mod**

When a Claude Code mod needs a model for a small task, for example labeling some text or writing a summary, it can make the request itself from inside a hook. The choice of method depends on whether the model should see the conversation. If only the mod's own prompt should go out, the method is `$.model.complete`. If the model needs the current conversation, with the mod's prompt added after it, the method is `$.model.fork({ prompt })`. Both live in the `$.model` namespace of the mods API, which a hook gets as its first argument, `$`.